Screenshots were the workaround at a craft-beer distributor. Each Friday an administrator captured the claude.ai screen that rates the company's security settings, and a developer retyped the outcome into an internal reporting tool.

That screen is the Security posture page, which compares Claude settings with Anthropic's recommended controls, and the Compliance API lets security tools read its data directly. The Activity Feed supplies the changes that the page records and takes the `read:compliance_activities` or `read:org_audit` scope. An endpoint supplies current results and takes `read:compliance_org_data` or `read:org_audit`.

The Compliance API has to be enabled first. The organization must be on Claude Enterprise with Security posture available to it, and its parent organization must have the Compliance API enabled. The developer also needs a Compliance Access Key with the matching scope.